**Worked example: from a technical discussion to an implementation plan in Whimsical**

A developer has spent a conversation with Claude talking through how a new feature should be built, and has pasted in some code along the way. The developer uses the Whimsical plugin for Claude. Its Claude marketplace listing says that it turns "ideas, conversations and code into visual explanations, editable diagrams and shared documents in Whimsical", and this conversation contains all three kinds of input.

First, the developer asks Claude to look for an earlier board on the same feature. The plugin allows a user to search the Whimsical workspace and read existing boards and docs without leaving the conversation with Claude.

Next comes the plan itself. One use case that the listing names is turning a technical discussion into an implementation plan with diagrams embedded directly in the document, so the developer asks for such a plan.

Revisions follow. Making changes and responding to comments are also possible from the same conversation. The plugin has a separate edit tool for each of several content types: `edit_doc`, `edit_sequence_diagram`, `edit_flowchart`, `edit_board`, `edit_mindmap` and `edit_wireframe`. The developer asks for one paragraph of the plan to be reworded and for a step to be added to a diagram.

The listing names two further use cases that the same developer could try at other stages of a project: brainstorming with sticky notes and mapping team processes.